Rate limiting for fast mode, the Claude Platform option requested with `speed: "fast"`, is handled by its own dedicated limit, apart from standard rate limits. Going over it makes the API respond with a `429` error, and the `retry-after` header on that response tells the client when capacity is available. Claude Models on Google Cloud (Google managed) is different: there, rate limits and quotas are managed by Google Cloud.